**Troubleshooting: a session resource delete ported to Claude Platform on AWS**

**Situation.** A curl command that deletes a Managed Agents session resource (a beta operation) was adapted from another platform to Claude Platform on AWS, and it does not return the expected confirmation. Compare it with this reference form:

```bash
curl https://aws-external-anthropic.$AWS_REGION.api.aws/v1/sessions/$SESSION_ID/resources/$RESOURCE_ID \
    -X DELETE \
    -H 'anthropic-version: 2026-10-21' \
    -H 'anthropic-beta: managed-agents-2026-04-01' \
    --aws-sigv4 "aws:amz:$AWS_REGION:aws-external-anthropic" \
    --user "$AWS_ACCESS_KEY_ID:$AWS_SECRET_ACCESS_KEY" \
    -H "x-amz-security-token: $AWS_SESSION_TOKEN" \
    -H "anthropic-workspace-id: $ANTHROPIC_AWS_WORKSPACE_ID"
```

**Check the region.** `$AWS_REGION` appears twice, once in the hostname and once in the `--aws-sigv4` string.

**Check the credentials.** The AWS form has no Bearer token. It signs with the access key ID and secret passed to `--user`, and sends the session token in `x-amz-security-token`.

**Check where the workspace goes.** A command copied from Google Cloud (Anthropic managed) has `workspaces/$ANTHROPIC_GOOGLE_CLOUD_WORKSPACE_ID` in its URL. The AWS form has no such segment and passes the workspace through the `anthropic-workspace-id` header instead.

**Check the Anthropic headers.** The Delete Session Resource endpoint defines three optional headers: `anthropic-version` and `anthropic-workspace-id` take strings, and `anthropic-beta` takes an array of AnthropicBeta values. The AWS form above sends all three. The version is `2026-10-21` and the beta value is `managed-agents-2026-04-01`, the same pair that the Claude API and Google Cloud examples use.